**Finding the right Bedrock client in a codebase with many languages**

A team whose services call Claude through `bedrock-runtime` (Claude on Amazon Bedrock) in several languages first needs to recognize the same SDK client under its different names. The client known as `AnthropicBedrock` comes from the SDK package for Amazon Bedrock, the package that also contains the `bedrock-mantle` client. Search each repository for the matching name:

| Language | `bedrock-runtime` client |
|---|---|
| Rust | `bedrock::Client` |
| Ruby | `Anthropic::BedrockClient` |
| PHP | `Bedrock\Client` |
| Java | `BedrockBackend` |
| Go | `bedrock.WithLoadDefaultConfig()` |
| C# | `AnthropicBedrockClient` |

Finding the name is half the audit. The other half is the version, because it decides whether a user profile ID, the value that attributes a request to an end customer, reaches Amazon Bedrock.

- **Latest version:** the client accepts the ID the same way the `bedrock-mantle` client does and sends it in the body's top-level `user_profile_id` field.
- **Earlier version:** the request stays unattributed until you add the ID to it yourself.

Upgrading every service at once is tempting, but some models need an earlier SDK version. Check whether a service calls one of them before you upgrade it. A service that has to stay on an earlier version must add the ID in its own code.

The search may also turn up a service that uses the SDK client for the Claude API. Replace it for Bedrock traffic. That client carries the ID in the `anthropic-user-profile-id` header, and Amazon Bedrock ignores the header. Don't expect an error to point you to the affected requests.